Certified queries, a beta feature of Claude Data, are the official queries that a company's data team has approved. Claude can reuse them when it builds new dashboards. Charts built on certified queries carry a badge, and a user can check a number by clicking it or by opening the data sidebar. The feature is on by default on Team plans and off by default on Enterprise plans.